The number in `scheduler.max_concurrent_turns` isn't the whole turn capacity of a self-hosted Claude Managed Agents server on `store.backend: postgres`. The server keeps extra slots that only subagent turns can use, a quarter of the setting's value and at least `4`. At the default of `128`, one server can run 128 turns plus 32 subagent turns. A value of `200` gives 50 extra slots, and a value of `8` gives 4, because the floor applies.